Two brothers build a mobile game together. One pays for a Pro plan and the other for a Max plan, and for a while their fresh sessions in Claude Code started on different model families. After an update, the brother on Pro saw that his sessions began on the same family as his sibling's, although he had chosen nothing.

Claude Code 2.1.280 explains the switch. That release changed the default model on Pro and Team Standard plans from Sonnet to Opus. The change brought those two plans in line with Max, Team Premium and Enterprise, whose default was already Opus. The same release added Claude Opus 5.5 (`claude-opus-5-5`) and made it the default Opus model.